A developer maintaining her team's internal wiki must record exactly which operations of a newly added crypto analytics connection consume paid usage. She needs the precise identifiers.

For the Nansen plugin for Claude, the answer is its 13 data tools. They are read-only and use Nansen API credits:

- `address_counterparties`
- `address_portfolio`
- `address_related_addresses`
- `general_search`
- `smart_traders_and_funds_token_balances`
- `token_current_top_holders`
- `token_discovery_screener`
- `token_info`
- `token_ohlcv`
- `token_quant_scores`
- `token_recent_flows_summary`
- `token_who_bought_sold`
- `wallet_pnl_summary`

The prefixes help her organize the entry: three names begin with `address_`, seven begin with `token_`, and the remaining three are `general_search`, `smart_traders_and_funds_token_balances` and `wallet_pnl_summary`. She also notes that the plugin requires signing in with a Nansen account, and that its three feedback tools sit outside this list because they are free.